Related legal entities are treated as one Contributor in claude-code-playground's contributor agreement: the entity making a contribution is grouped with any entity that controls it, any entity it controls, and any entity under common control with it. The party signing with Anthropic, PBC is either the copyright owner or a legal entity that the copyright owner has authorized. Version 2.2 of the project's Individual Contributor License Agreement puts both rules in its definition of the term "You".